**Must I parse streamed tool input JSON by hand?**

*My understanding is that when streaming with tools in Claude's Ruby SDK, I have to concatenate every `partial_json` fragment and parse the result before running the tool. Correct?*

That work is already done for you. In the Claude API Ruby SDK, the accumulated message (the full message returned by `stream.accumulated_message` when the stream ends) holds the tool input in parsed form. Go through its content blocks, select those whose type is `:tool_use`, and read `input`. With `stream` created by `client.messages.stream` and `tools:`, the code is:

```ruby
stream.accumulated_message.content.each do |block|
  puts block.input if block.type == :tool_use
end
```

The comparison uses the Ruby symbol `:tool_use`. The `partial_json` fragments remain available through `stream.each` if you want to display the input as it arrives.